Tomás works in the marketing division of a food group. Claude for Word refuses a document whose Microsoft tag his own Claude admin never picked. The group's logistics division has a separate Claude organization, and both divisions share one Microsoft directory.

The shared directory explains it. Sensitivity label blocking, available on Enterprise plans, stops Claude for Excel, PowerPoint, Word, and Outlook from reading content with chosen Microsoft Purview sensitivity labels. Each Claude organization sets it up by connecting its Microsoft Entra tenant and choosing labels.

In the add-ins, labels are blocked for members who are signed in with an account in that Claude organization. If another Claude organization has also connected the same tenant, the add-ins block the labels that either organization chose. A label selected only by the logistics division is therefore blocked for Tomás too. He can use a different document or ask his admin.